One timestamp on an Anthropic Compliance API Security posture activity ends up in two forms after mapping to Open Cybersecurity Schema Framework (OCSF) 1.6.0. The RFC 3339 text of `created_at`, for example `2026-11-12T15:04:32.517208Z`, is copied as it is to `metadata.original_time`. The numeric form counts milliseconds since the Unix epoch, truncated to a whole number, which gives `1794495872517` for that example. That number belongs in the `time` attribute.